`ParseError`, in Model Context Protocol (MCP) specification version 2026-07-28, is the JSON-RPC error with code -32700. It indicates that the server received invalid JSON, and it is returned when the server cannot parse the JSON text of a message. An error object of this type looks like this:

```json
{
  "code": -32700,
  "message": "Parse error: Invalid JSON"
}
```